For a valuation multiple like P/E or EV/EBITDA, the required format is 0.0x, and for a percentage the default is one decimal place, 0.0%. Any zero, even a zero percentage, should show as "-", an effect produced with a number format such as `$#,##0;($#,##0);-`. These financial-model formatting rules are given to Claude by the `xlsx` skill, found in the Excel demo of Anthropic's claude-agent-sdk-demos GitHub repository.